# Handover memo: the scripts behind our Claude Enterprise organization

**To:** the incoming workplace tools administrator

You are inheriting four scripts for our Claude Enterprise organization, the kind of organization in which staff use Claude apps such as claude.ai. Each one calls a different Anthropic administrative API. An Enterprise Admin API key manages the organization only through the APIs that its scopes cover, so check a key's scopes before you reuse it for another script.

**1. Roster script (Admin API).** It keeps members and groups in line with our staff list. Both can be managed programmatically through the Admin API, and Anthropic documents this under the heading User management. Groups connect members to custom roles. They belong to the parent organization, the one that holds our linked organizations. Separately, each member has one organization role, such as primary owner, organization owner or user.

**2. Adoption script (Analytics APIs).** It reports how people use Claude. The Analytics dashboard in claude.ai covers the same subject for anyone who prefers to look in a browser.

**3. Spend script (Usage and Cost Analytics API).** It reports token usage and cost. Questions about money go here, not to script 2.

**4. Records script (Compliance API).** It reads activity records, which is how code audits activity in a Claude organization. Because ours is a Claude Enterprise organization, the same API can also read chats and files. That extra reach is specific to Claude Enterprise, so don't assume it if you adapt the script for a Claude Console organization, the kind used for building with the Claude API. The Compliance API is turned on once for the parent organization and applies to every linked one.